**Q: I'm tweaking graders all afternoon and don't care about the no-plugin comparison yet. Is there a cheaper way to run my Claude Code plugin evals?**

Pass `--ablation none` to `claude plugin eval`. Normally each case runs in two arms, one with the plugin loaded and one without. With this flag every case runs the with-arm only, which halves the cost:

```bash
claude plugin eval . --ablation none
```

You get no `W/OUT` score and no `Δ` (the with-plugin score minus the without-plugin score). Be careful when comparing numbers between modes. A two-arm run excludes some graders from the score, such as `tool_used` graders whose `tool` is `Skill`, but under `--ablation none` nothing is excluded. The same suite can therefore produce a different absolute score in the two modes.